**Q: When I accept one of the follow-ups at the end of a portfolio rebalance review, where does the extra work show up?**

A: It goes into the review's markdown file, and the place depends on the type. The portfolio-rebalance-review skill in Anthropic's Claude for Financial Advisors plugin tells Claude to name each offer plainly and run only what the advisor accepts. A further read, such as thematic and factor exposure, is folded into the file's Further reads section and framed as the analytics platform's own finding. An alternative approach, such as contributions only, goes beside the plan it is an alternative to. The current-against-proposed comparison folds in where Step 4b says, which is the drift analysis's Before / After section.